**Q: Enabling package managers in my agent's environment just lets it download from registries. That's harmless, surely?**

It opens more than registries, and it permits more than downloads. In a `limited` Claude Managed Agents (beta) cloud environment, `allow_package_managers` makes the package manager hosts reachable to code in the sandbox. Those hosts include every repository and path on `github.com`, `gitlab.com`, and `bitbucket.org`. Anyone can publish content on those three sites, and sandbox code can upload files to them. A prompt injection could use any host the sandbox reaches to copy files out, so these hosts count as exit routes.

The setting is named `allowPackageManagers` in the Java and PHP SDKs, and `AllowPackageManagers` in C# and Go.